`include_archived` is a Boolean argument of the `anthropic_beta_vaults` data source, which lists vaults in the Anthropic Terraform provider. It decides whether archived vaults are part of the results. The argument is optional and its default is `false`, which means that archived vaults do not appear unless the configuration sets it to `true`.

```hcl
data "anthropic_beta_vaults" "all" {
  include_archived = true
}
```